**Outside contributors work from forks and have no write access to our repos. So they can't reach Claude through our GitHub Actions federation rule, can they? It matches `repo:your-org/*`.**

They can. A Workload Identity Federation (WIF) rule decides which workflow runs may exchange GitHub's identity token for an Anthropic access token, and `subject_prefix: "repo:your-org/*"` on its own is far too wide. It accepts every repository under your organization. Since nothing constrains `ref`, it also accepts `pull_request` runs triggered from forks. The practical result is that anybody who can open a pull request against one of those repositories could come away with a federated Anthropic token. Tighten the rule's `match` block: name one repository in `subject_prefix`, and add a `ref` such as `refs/heads/main` under `claims`.